A ticket-sales chatbot on the Claude API must stop offering a concert once seats run out. The developer currently pastes "SOLD OUT, do not offer" into the customer's next message, where it sits as ordinary user text. He wants the notice to come from the business running the app.

A mid-conversation system message carries that standing. On models that support the feature, a message with the `system` role appended to `messages[]` is treated as an operator-authority instruction instead of user text. The operator here is the ticket company.

```json
{"role": "system", "content": "Friday's concert is sold out. Stop offering it."}
```

It needs no beta header and leaves the cached prompt prefix intact. Where the model lacks support, the developer falls back to a `<system-reminder>` text block inside the user turn:

```text
<system-reminder>Friday's concert is sold out. Stop offering it.</system-reminder>
```